**Strange one: my agent edited a file in a `read_only` memory store with a shell command, then read its own edit back. Is that a bug in self-hosted Managed Agents sandboxes?**

That's expected behavior. In a self-hosted sandbox, `read_only` protects a memory store from upload, so the edit doesn't reach the store that Anthropic hosts. It doesn't protect the working copy under `/mnt/memory/` from local modification. The `bash` tool can still change that copy, and later tool calls in the same session read the changed version until the store next changes that memory.

If the agent must not alter even its local view, you have two options: disable `bash` for the agent, or mount the memory path read-only in your sandbox.